Freelance web developer Priya looks after sites for four clients. One sells tea through Shopify, one publishes on WordPress, one built a salon site on Wix, and the fourth has a site that Priya coded by hand. All four have asked about customer support, and she wants to know whether a single tool could fit every site.

For the Chatway customer support plugin, which manages customer support across several channels in Claude, the Claude marketplace listing gives a direct answer: "Works with Shopify, WordPress, Wix, and any website." The tea shop, the publisher and the salon are each on a platform that the listing names. The hand-coded site uses none of those three, and it falls under the final phrase, "any website". Going by the listing's claim, Priya can consider Chatway for all four clients.